**Server-side fallback: who benefits**

Server-side fallback, in beta on the Claude Messages API, reruns a refused request on another model within the same API call, so the app has no retry code to write. That makes it usable over plain HTTP and from languages that have no SDK. It also fits developers who need one request to yield an answer even if the first model declines, those who would rather not keep a list of fallback models current, and those who have tested a particular model and want it to take over.